# A Seller's Day with Anthropic's Sales Plugin

The Sales plugin in anthropics/knowledge-work-plugins has nine skills in a group called "Your day". Laid out in time, they run as follows.

**First use.** `setup` shows which tools are connected and what each unlocks, learns the seller's writing style and renders a starter dashboard.

**Morning.** `daily-briefing` lists today's meetings with account context, deals closing soon, waiting customer emails and top actions. `inbox-sweep` sorts unread customer emails by priority and drafts replies.

**Before a call.** `call-prep` assembles a brief: attendees, account history, prior call context, open opportunity status and discovery questions.

**After the call.** From a transcript or notes, `call-summary` writes a follow-up email draft, a team summary and proposed updates to the CRM, the customer relationship management system. `log-activity` records a call, meeting or email against the right account, opportunity and contact. For the next conversation, `schedule-meeting` finds a time, drafts the invite, books it on the calendar and logs it to the CRM.

**Close of business.** `end-of-day` covers calls processed, the CRM being current, commitments captured and tomorrow's top three.

**End of the week.** `weekly-wrap` summarizes what closed, moved and slipped, and what is on deck Monday.

Several of these steps change things outside the conversation. In version 2.0, skills can update CRM records, create email drafts or send email, post to chat and book meetings when the seller asks, within each connector's permissions. A change that a skill suggests on its own is shown to the seller first, along with its evidence.